Next month a ski resort's IT group intends to swap the built-in roles on its self-hosted Claude Managed Agents server for an authorization service it wrote in-house. The migration checklist covers sign-in and permissions. It says nothing about the agent that posts a slope-conditions summary at dawn.

That agent runs from a scheduled deployment, the feature that starts an agent at set times with a new session per run. Once a custom authorization service replaces the built-in roles, scheduled deployments are no longer available. The existing ones stop running, and no alert announces it.

The checklist therefore needs two more items. First, note every scheduled deployment that currently exists and when it fires. Second, set up an outside scheduler, such as cron, that starts each session at those times after the switch.